**My app won't start a sandbox session on Windows and the error says `srt_win_outdated`. I never even granted profile access, so why am I getting this?**

Anthropic Sandbox Runtime on Windows (alpha) raises `srt_win_outdated` when the `srt-win` binary does not report the capabilities the library needs. The check happens whether or not a profile read grant is recorded at that moment, so having no grant does not exempt you. The reason is that `srt-win` is what writes a session's own read denies on granted paths, and the library relies on it to do so. The library and `srt-win` can end up as different builds when a program embeds its own, and such a program's session refuses to start if that binary lacks the needed capabilities.